**Estimating a cache-heavy workload on Claude Mythos 5.2**

Ten million tokens read from the prompt cache cost $10 USD on Claude Mythos 5, at $1 per million. After an upgrade they cost $2 USD, at $0.20 per million, a rate tied to the model and not to all of Claude Platform. Uncached input falls from $10 to $8 USD per million tokens, and output from $50 to $40 USD. The lower set of prices belongs to Claude Mythos 5.2 (`claude-mythos-5-2`), which organizations can use once verified through Anthropic's verification programs.